Solve Intelligence builds attorney judgment into its patent drafting product through templates, prompt libraries, project instructions and custom skills. Anthropic's case study says Claude follows them at every step, so drafts match each attorney's and firm's style. Partnerships Lead Angel Wang gave the reason: "Two excellent attorneys can look at the same invention and make very different choices about claim scope, drafting style, level of detail, or how aggressively to distinguish the prior art."